**Q: If I'm letting an agent run long coding tasks on its own, what does Boris Cherny say matters most?**

Verification. Boris Cherny, creator of Claude Code at Anthropic, made the point in an Office Hours conversation with Spotify's Niklas Gustavsson. He was talking about closed-loop development, in which an agent is given a task, may have to fan out and break that task down, and needs to do a lot of work without a human in the loop. In that setting, he said, verification is "just the single most important thing."

Cherny also named a common mistake he sees: companies under-investing in how well the verification loop works. Gustavsson agreed and said it was true for Spotify as well.